A new operations lead at a logistics company has inherited a Plugin that his organization owns. Before touching anything, he wants to know which colleagues it is meant for and which of those decisions was recorded last.

He can find out with List Plugin Installation Settings, a beta endpoint in the Claude API:

```
GET /v1/organizations/plugins/{plugin_id}/installation_settings
```

The request lists the installation settings of an organization-owned Plugin, and those settings say which members the Plugin is for. He puts the Plugin's identifier in place of `{plugin_id}`. The list is ordered with the most recently created setting first, so the top entry is the newest one and older settings follow it. The ordering is by creation, which means that he should read the first entry as the latest setting to be created.